**`stop_details.resumption.type` and the token beside it**

`stop_details.resumption.type` reports whether a response under Resumable Messages (a Claude API beta) can be resumed. When its value is `available`, the same object holds the `token`:

```json
{"type": "available", "token": "..."}
```

Two other values exist. One is `unavailable`, and the other is `available_on_other_model`, which appears at a refusal. Because new types can be added, code should compare the value with `available` and not try to list the remaining types.